List Plugin Marketplaces (`GET /v1/organizations/plugin_marketplaces`, Plugins API, Claude Enterprise only) returns paginated results. The response holds a `data` array of `plugin_marketplace` objects and `next_page`, a string or null. Sending that token as the `page` query parameter (maximum length 2048) retrieves the following page. `limit` controls the items per page: default 20, minimum 1, maximum 1000.

```bash
curl "https://api.anthropic.com/v1/organizations/plugin_marketplaces?limit=100&page=page_MjAyNi0wOS0xNlQxNDowNTowOVo" \
    -H 'anthropic-version: 2026-10-21' \
    -H "Authorization: Bearer $ANTHROPIC_API_KEY"
```